Who calls whom? A developer at a commercial bakery chain has to explain, on a whiteboard, how a store manager's question in claude.ai reaches the private oven-scheduling server. Her first arrow points from Anthropic into the company network.

For an MCP tunnel in Claude Enterprise, that first arrow points outward. The tunnel stack runs inside the network beside the Model Context Protocol (MCP) server, and its `tunnel-client` container connects out to Anthropic and stays connected. When a member uses the connector:

1. Claude sends an encrypted request to the tunnel client.
2. The tunnel client passes it, still encrypted, to the proxy, `mcp-proxy`.
3. The proxy decrypts it, finds the route and sends the request to the MCP server.
4. The response returns along the same path, encrypted from the proxy back to Claude.

The stack therefore needs outbound connections to Anthropic.